**`get_max_possible_tokens(client, prompt)` in Python**

`get_max_possible_tokens` asks the Claude Messages API for as much output as fits and prints `response.usage.output_tokens` with a label for how generation ended. Its `max_tokens` stays at 20000 because the Anthropic Python SDK requires streaming above about 21k. A `max_tokens` stop means exactly the requested amount was generated.

```python
def get_max_possible_tokens(client, prompt):
    response = client.beta.messages.create(
        model="claude-opus-5-6",
        messages=[{"role": "user", "content": prompt}],
        max_tokens=20000,
    )
    n = response.usage.output_tokens
    match response.stop_reason:
        case "model_context_window_exceeded":
            print(f"Generated {n} tokens (context limit reached)")
        case "max_tokens":
            print(f"Generated {n} tokens (max_tokens reached)")
        case _:
            print(f"Generated {n} tokens (natural completion)")
    return next((block.text for block in response.content if block.type == "text"), "")
```